**Q: I added a connector to Claude myself, and when its app opened I noticed the word "Unverified". Why is that showing up?**

A connector that you add yourself is a Custom connector, and Anthropic hasn't reviewed it. While a Custom connector's MCP App is open, Claude can mark the connector **Unverified**, which fits that status.

This sets it apart from the two labels that come with a listing in the Claude Connectors Directory. Verified connectors have had their tools tested by Anthropic for quality and compatibility, and Community connectors were screened before listing. A Custom connector carries neither review label. If someone other than Anthropic built it, keep it only if you trust that developer or organization.